`/commit`, the commit-creating slash command in Anthropic's Commit Commands Plugin for Claude Code, has several features listed in the plugin's README beyond drafting a message in the repository's style. The README says that it follows conventional commit practices, that it avoids committing files with secrets such as `.env` and `credentials.json`, and that it includes Claude Code attribution in the commit message.